**Q: Do I have to say something like "run QC" for the ib-check-deck skill to apply, or will plain requests work?**

Plain requests work. The description of `ib-check-deck`, a skill in the Pitch Agent plugin of Anthropic's anthropics/financial-services repository, says to use it whenever a user asks to review, check, QC, proof or do a final pass on a deck, a pitch or client materials. It also lists informal phrasings that count: "check my numbers", "reconcile figures across slides", "is this client-ready" and "what am I missing before I send this out". A banker who asks any of these about a pitch deck is asking for the kind of review the skill covers, with no special command wording required.